`toolTimeoutSec` is an integer field on a remote entry of `managedMcpServers`, the managed-configuration key that lists MCP servers for Claude Desktop on 3P. It sets the maximum number of seconds that Claude waits for one tool call to that server. For Claude's calls to this server it takes the place of `mcpToolTimeoutSec`. When the field is left empty, the MCP tool call timeout applies. The value must be a whole number from 5 to 3600, and the app ignores any other value.

```json
"toolTimeoutSec": 600
```